**Can the Expo connector for Claude ship my app to the stores, and do I need any accounts set up first?**

It can, on one condition. The Expo connector submits apps to the App Store and Google Play, and this requires an Apple or Google developer account connected on expo.dev. Submission belongs to the connector's builds and submissions feature, which also lets the agent start cloud builds, cancel them, inspect them and read their build logs. An agent can therefore start a build, look at the logs if something goes wrong, and submit the app to a store once the developer account is connected on expo.dev.